**A token estimate is not a pass**

A batch job might price each photo first and treat any photo that returns a count as safe to send to Claude. That assumption can fail: the Messages API enforces its own request limits and may reject an image that was counted without complaint. The estimate comes from the image's dimensions alone, with no full processing of the image. This is how the Token counting endpoint works, so the job still has to handle rejections at send time.